**The Project coordinator toggle**

**Project coordinator** is a toggle that may appear in the **New project** dialog when you create a Claude Code project (public beta). If you see it, leave it on. Turning it off creates a classic project, the earlier kind of project in claude.ai chat and Cowork, which groups conversations and reference files but has no threads. Threads are the worker sessions that Claude starts in a coordinated project.